An administrator at an engineering consultancy is running a trial of a company add-on with one team. She needs to configure it for that team now, adjust it during the trial and clear the team's setting when the trial ends.

The beta organization Plugins API on the Claude platform handles this with two methods on one path:

```
POST   /v1/organizations/plugins/{plugin_id}/installation_settings/{target}
DELETE /v1/organizations/plugins/{plugin_id}/installation_settings/{target}
```

An installation setting says which members an organization-owned Plugin is for. The `POST` request, Set Plugin Installation Setting, either sets or changes that setting, and its target is the whole organization or one RBAC Group. The `DELETE` request, Remove Plugin Installation Setting, removes the Plugin's own setting for that same kind of target. She uses `POST` with the team's RBAC Group to start and to adjust, then `DELETE` to finish.